`PROJECT_NAME` is the setting that the agent in the Long-Horizon Coding Agent Demo (anthropics/riv2025-long-horizon-coding-agent-demo, archived) uses to find build plans and configure each project; the default app is called Canopy. For a new project, the README recommends an interactive guided setup started inside the repo:

```bash
claude
```

The README says Claude will then check prerequisites, help create a BUILD_PLAN.md, deploy infrastructure and trigger the agent, all conversationally.